Because Claude Managed Agents webhook payloads hold only an event type and resource IDs, handlers typically retrieve the resource to learn its current state. That step has no target when the resource has been removed. In that situation the handler records the removal from the event alone and returns a 2xx response to acknowledge it. The types to handle this way are `session.deleted`, `vault.deleted`, `vault_credential.deleted`, `agent.deleted`, `deployment.deleted`, `environment.deleted` and `memory_store.deleted`.